A finance director is opening a fresh document workspace for a refinancing and expects to reorganize it as the deal moves along. Before relying on Claude for the job, he wants to see what the Papermark plugin can do with a data room, Papermark's secure workspace for deal documents.

The plugin's Claude marketplace listing names nine tools for this work. For the data room itself there are `create_dataroom`, `get_dataroom` and `delete_dataroom`. Folders inside a data room have `create_dataroom_folder`, `get_dataroom_folder` and `delete_dataroom_folder`. The documents in a data room are covered by `attach_dataroom_document`, `detach_dataroom_document` and `list_dataroom_documents`.

The director does not have to memorize these names, because the listing says users can create data room structures in natural language. He can describe the room and folders he wants after connecting Claude to Papermark.